Documents get pulled in automatically once a connector such as Box is connected; until then, the user pastes them by hand. Connecting Box takes different steps in each product: Claude Code users add the Box MCP (Model Context Protocol connector) to their config or go through `/mcp`, while Claude Cowork users follow Settings → Connectors → Add → Box → sign in. These steps are the sample wording that the cold-start-interview skill of Anthropic's privacy-legal plugin (claude-for-legal repository) gives Claude for explaining how to hook up an unconnected connector.